# Case study: an agent that builds Java services and container images

A platform team ran a build agent on Claude Managed Agents (beta) in a cloud environment with `limited` networking. The agent needed Maven and Gradle artifacts, Ubuntu packages, container images and one MCP server.

**Build hosts.** Setting `allow_package_managers` to `true` covered all three build needs through the list that Anthropic maintains and can change:

- Java: `repo1.maven.org`, `repo.maven.apache.org`, `services.gradle.org`, `plugins.gradle.org`, `plugins-artifacts.gradle.org`
- Ubuntu apt: `archive.ubuntu.com`, `security.ubuntu.com`, `ppa.launchpad.net`
- Containers: `registry-1.docker.io`, `auth.docker.io`, `production.cloudflare.docker.com`, `download.docker.com`, `ghcr.io`

**The MCP server.** Two options existed. The team could set `allow_mcp_servers` to `true` (`allowMcpServers` in their Java SDK code; PHP spells it `allowMCPServers`, C# `AllowMcpServers`, Go `AllowMCPServers`), which opens the MCP endpoints configured on the agent. They could instead add the server's host to `allowed_hosts`. With one server, they listed the host.

**The remaining risk.** The agent built repositories written by outside contributors, and repository files can carry a prompt injection, as can fetched web content and third-party tool output. Access works per host, so `ghcr.io` and the other hosts accept uploads as readily as downloads, with any credential a command supplies. Only Go's module services, such as `proxy.golang.org`, are held to some `GET` and `HEAD` requests.

**Mitigation.** An environment without `packages` can keep `allow_package_managers` at `false` and name just the hosts it needs. This one specified `packages`, so the flag had to stay on. The team used the other control and set the `bash` tool's permission policy to `always_ask`; `auto` is the other recommended value.